Long tutoring sessions in a chemistry-homework app get pruned from the front to stay small. One student's session started a slow molecule simulation early on. By the time its outcome is ready, the turns that requested it have been cut, and the Messages API responds with the 400 error ``unexpected `tool_use_id` found in `tool_result` blocks``.

The outcome is a late result, a further result for an async tool call that was first answered as running, and no async call in `messages` has its `tool_use_id` anymore. Trimming history causes this, and so does dropping the messages before a `compaction` block. If the app stored the full transcript, it puts the missing messages back, including both the call and its results. With no copy, it drops every result of that call. Claude doesn't receive dropped output, though a later call to a status-reporting tool can return it.